The `Active matter:` line sits under `## Matter workspaces` in the practice-level CLAUDE.md, the practice profile of Anthropic's ip-legal plugin (claude-for-legal repository). The plugin's matter-workspace skill calls it "the single source of truth" for which matter is active, and no separate state file exists. Running `/ip-legal:matter-workspace switch <slug>` edits the line. Running `/ip-legal:matter-workspace none` sets its value to `none — practice-level context only`.